The `dsar-response` skill in Anthropic's privacy-legal plugin tells Claude not to narrow the list of exemptions for a Data Subject Access Request (DSAR) on a subjective call. Claude proposes exemptions wherever a good-faith basis exists and flags the uncertain ones, and the attorney narrows the list before the response goes out. The stated principle is "Prefer the recoverable error." Once material has been disclosed, an exemption is functionally gone, while over-asserting a plausible exemption can be corrected in attorney review.